A data analyst at a logistics firm opens Claude on Monday and finds that it no longer responds to her requests because her company's spending has hit a stop. She messages the IT help desk, but the technician there has no billing rights and can't help. She needs to know whom to ask.

On a Claude Enterprise plan, three kinds of people can take the steps that get stopped usage going again: Owners, Primary Owners, and anyone with a custom role whose Billing permission is set to "Can manage". These same people set spend limits, the caps on how much the organization or one user may spend, in Organization settings > Usage. The analyst should find one of them. What that person does next depends on whether the plan is self-serve, sales-assisted or billed through AWS Marketplace.